**Comparison: searching connected tools versus uploading in prospect intake**

The prospect-intake skill in Anthropic's Claude for Financial Advisors plugin does not expect documents to arrive with the request. In Step 1, "Find the Files", Claude is to put one question to the advisor: look in connected tools, or upload in the chat. The answer selects one of two paths.

| | Connected tools | Upload |
|---|---|---|
| Origin of the files | CRM (Redtail, Salesforce, Wealthbox), the firm's document store, email | The advisor supplies them |
| Method | Parallel search, so one empty system doesn't hold up the rest; two connected CRMs are the one exception | PDF, CSV, screenshot or pasted text |
| Main caution | With no CRM, document store or email connected, say so plainly and switch to upload | Wait for the files themselves and don't proceed on a promise of them |

The search path includes an extra source of information. A meeting-intelligence tool such as Zocks may already hold a conversation with the prospect. When one is connected, the skill has Claude check it and reuse what it captured, including goals, life details and account mentions. Those facts are cited as coming from that conversation, and neither the advisor nor the prospect is asked for them again.

On the upload path, a gap in the files stays a gap while Claude waits. The skill forbids inventing holdings to fill it.

Two requirements hold on both paths. The prospect's name is required either way. The files are also confidential either way: Claude is to read only those confirmed as the prospect's, and to carry into the summary, handoff and memo only what each of those outputs needs.